**Q: One of our heaviest Claude chat users has nothing under `chat` or `cowork` in the Enterprise cost report, only `chat_cowork_unified`. What is that?**

`chat_cowork_unified` stands for Chat and Cowork unified, which puts Cowork's features inside claude.ai chat. When a member has it turned on, the legacy per-user cost report (`GET /v1/organizations/analytics/user_cost_report`) reports that member's chat and Cowork usage under this `product` value instead of `chat` or `cowork`. A filter listing only `chat` and `cowork` would miss that usage.

The value is accepted as a filter only where Chat and Cowork unified is available. To see `product` at all, include it in `group_by[]`. The report requires a Claude Enterprise plan and an API key with the `read:analytics` scope.